**Updating a cost estimate built on $10 and $50**

A budget that assumes $10 USD per million input tokens and $50 USD per million output tokens reflects Claude Fable 5.1 rates. For a job of 5 million input tokens and 2 million output tokens, those rates give $150 USD. At $8 USD for input and $40 USD for output, the same token counts come to $120 USD. The lower pair of rates belongs to Claude Fable 5.2, so both figures in the estimate need replacing after a migration to that model.